A hand-built `ClaudeModel` pairs a model ID with the capabilities that you declare for it. Claude for Foundation Models, the beta Swift package, requires one for any Claude model ID that isn't compiled in as a constant, and it deliberately offers no shorthand that guesses capabilities. Pass the value as the `name:` argument of `ClaudeLanguageModel`. Declare accurately, because sending a field that the model rejects is a hard error.

```swift
let custom = ClaudeModel(
  id: "claude-experimental-x",
  capabilities: .init(samplingParams: false, effortLevels: [.low, .high])
)
ClaudeLanguageModel(name: custom, auth: .appAttest(clientID: "clid_..."))
```